Twice the monthly ceiling separates two Claude API usage tiers: $1,000 USD per calendar month is the most a Build organization can spend, against $500 USD for a Start organization. A finance lead who needs to confirm which cap applies, or who wants to set the organization's own limit, opens `platform.claude.com/spending/spend-limits`, the Spend limits area of the Claude Console.